**`OTEL_EXPORTER_OTLP_HEADERS` in Claude Code**

`OTEL_EXPORTER_OTLP_HEADERS` holds the authentication headers that Claude Code sends with OTLP telemetry exports, for example `Authorization=Bearer token`. Two per-signal versions exist: `OTEL_EXPORTER_OTLP_METRICS_HEADERS` for metrics and `OTEL_EXPORTER_OTLP_LOGS_HEADERS` for logs. These are merged with the general headers for that signal and don't replace them. When the general variable is set in managed settings on v2.1.217 or later, Claude Code removes developer-set per-signal versions.

```bash
export OTEL_EXPORTER_OTLP_HEADERS="Authorization=Bearer token"
```